**Reconnecting machines in Claude Science without Remote Control**

Members who reached machines over SSH from the standalone Claude Science app need to reconnect every one of them in Claude. Admins don't have to enable **Remote Control** to permit this, because that feature is controlled separately and can remain off. Where SSH is available, the organization's earlier choice about it is preserved through the move, since the app's **SSH** setting carries over to Claude.